**`$span` versus `$scope`: which do I clean up around a Claude call?**

*Coming from another language's OpenTelemetry API. In PHP I get two variables when wrapping an Anthropic SDK call. Do both need closing?*

Both do, with different methods: detach the scope, then end the span, in a `finally` block. The whole pattern for tracing an Anthropic PHP SDK call under an application span looks like this:

```php
use OpenTelemetry\API\Globals;

$span = Globals::tracerProvider()->getTracer('my-service')->spanBuilder('summarize_issues')->startSpan();
$scope = $span->activate();

try {
    // Anthropic SDK call
} finally {
    $scope->detach();
    $span->end();
}
```

`startSpan()` gives you `$span`, and `activate()` makes it the active span and returns `$scope`. The string `my-service` names the tracer and `summarize_issues` names the span. With the cleanup in `finally`, both calls run even if the SDK call throws.